Three errors in an agent's report mean the sandbox policy held and nothing needs fixing: `Permission denied` for `/etc/hi.txt`, `curl: (7) Failed to connect` for `example.com`, and a 403 carrying `"error":"policy_denied"` for `/v1/models`. Meanwhile the agent should have written to `/workspace` and `/tmp` without trouble. Both network denials also show up in OpenShell's own logs for the sandbox named in `$sandbox`:

```
openshell logs "$sandbox" --source sandbox -n 500 | grep -E 'ALLOWED|DENIED' | grep -v SSH:
```

These are the expected results of `openshell/`, the NVIDIA OpenShell demo for Managed Agents in claude-quickstarts.